At a small analytics company, Dalia runs an MCP (Model Context Protocol) server and currently emails customers a folder of agent instructions that they copy onto their machines. She would prefer the server itself to deliver those files, and she wants to see how an existing server went about it. The MCP Skills Extension, SEP-2640 (created 2026-04-23), fits her goal: each file in a skill directory becomes an MCP resource, and a server declaring the extension implements `skills/list` and `skills/get`. For a server-side example, SEP-2640 names one prototype server implementation, the GitHub MCP Server, in pull request github/github-mcp-server#3046. Dalia can read that pull request as a worked example of the serving side. It is listed as a prototype, so she should check requirements against the current MCP specification, which is authoritative over the Final SEP.